`eastus2` and `northcentralus` are the Azure regions to prefer for a key vault that backs Claude's customer-managed encryption keys (CMEK). A vault in either of them gives the lowest latency. This guidance belongs to the vault check done before creating the key in Azure Key Vault, and it applies to setups for Claude Platform as well as Claude Enterprise.